**Why anyone should believe the final number**

At the end of an improvement loop on a Claude-powered app, the reported result is the test-set delta against the starting point. That figure is credible only if the changes were designed without knowledge of the cases that produced it. All reading and analysis therefore happens on train transcripts, while test transcripts stay closed and their content shapes nothing. The cases kept apart in this way form the held-out set, the sole safeguard in eval hill-climbing against taking overfitting for a genuine gain.